**With our old ML classifier, a new category meant a big relabeling project. What should I aim for when I add a ticket type to a Claude-based router?**

Aim for adaptation within 50–100 sample tickets. The criterion is called adaptation speed, and it captures how quickly Claude adjusts to new categories or to shifts in ticket patterns. Test it by introducing new ticket types, then measuring the time the model needs to reach satisfactory accuracy on those categories. More than 90 percent is an example of a satisfactory level. Unlike a traditional ML approach, where change is laborious and data-intensive, Claude can take on new classes or altered class definitions without extensive relabeling of training data.